**Cognition's Devin and the bet on long-running cloud agents**

Cognition built Devin, its autonomous AI software engineer, in early 2024. Devin takes on jobs that engineering teams rarely reach, including codebase migrations, backlogs of bugs and features that keep slipping. Its customers range from high-growth startups to Fortune 500 companies, so the code it writes must be reliable and ready for production. A small bug introduced quietly can cause real problems downstream.

The company was founded on a bet that agents should run in the cloud for hours at a time. During Cognition's first year, the models were not ready for that. One ceiling that remained even as models improved was how long an agent could run before it lost the thread. Silas Alberti, Cognition's SVP of Research, described the period before Claude Fable 5 this way: "Before Fable, you could delegate agents that could stay on-task for a couple of minutes, maybe an hour." Past that point, sessions drifted. An earlier model asked to weigh five ideas at once would lose track of them and become confused.

In a claude.com article dated July 10, 2026, Alberti said that Claude Fable 5 makes the full version of the founding bet viable, and that part of it was already in the product. Devin can watch a Slack channel and step into an issue without anyone tagging it. It can also monitor production and triage a spike on its own. According to Alberti, when Devin gets one of these right it feels "like a real engineer on the team."